An on-call developer for a mobile banking app sees that a new crash has been recorded in Sentry. He wants to work on the fix, but he keeps switching from his command line to a browser to look up the error again.

Integrating Claude Code with the Sentry MCP server removes that switch. An MCP server exposes a service's tools and resources so that Claude Code can use them, and the Sentry one gives access to errors and issues from Sentry. With the integration in place, the developer can debug using the context of those issues without leaving the terminal. Anthropic gave this as an example when it announced remote MCP server support in Claude Code on June 18, 2025.